Suppose a request pairs a long written report with several chart images and asks for a written analysis. The job calls for a model that reads text and images and answers in text. Claude Opus 4.8 works this way, offering a 1M-token context window and up to 128K output tokens when called through the synchronous Messages API.